`resource_link` and embedded `resource` are two ways for an MCP (Model Context Protocol) tool to return content: the first is a pointer that the client fetches later, and the second inlines the full content. The tool-design reference of the `build-mcp-server` skill, in the `mcp-server-dev` plugin of anthropics/claude-plugins-official, recommends the link for large payloads or when the client might not need the content, which lets the client decide. It recommends embedding when the content is small and always needed.

```
{ type: "resource_link", uri, name?, description? }
{ type: "resource", resource: { uri, text|blob, mimeType } }
```